The `url`, `path` and `error` fields of a download entry are quoted and escaped by the Claude API when it renders them for the browser use tool (`browser_toolset_20260801`). A download entry is an item in the `state_changes` of a `browser_state` block. The API wraps each of these three values in double quotes and escapes double quotes and backslashes inside them, so your application should not pre-escape them. A rendered path looks like this:

```text
Saved to "/home/user/downloads/price-list.csv".
```